The saved instructions for a bakery's ordering assistant read, in part: "You are warm and concise. Today, plan the flour order for 300 croissants." Each morning someone edits that second sentence by hand.

Two kinds of text are mixed here, and Claude Managed Agents (beta) gives each its own place. An agent, the reusable and versioned configuration, has a `system` field for the system prompt, which defines behavior and persona. User messages are distinct from it and should describe the work to be done. The lasting part goes into the agent, shown in Python:

```python
agent = client.beta.agents.create(
    name="Bakery Ordering Assistant",
    model="claude-opus-5-6",
    system="You are a warm, concise ordering assistant for a bakery.",
)
```

The croissant request becomes a user message in that morning's session, and the agent stays unedited.